**Q: First day with the TypeScript SDK. I hold a Claude Managed Agents `session` object and want to say hello and see what comes back. Is it send, then listen?**

It's the other way round: start listening, then send, then read. There are three steps:

```ts
// 1. Open the event stream
const stream = await client.beta.sessions.events.stream(session.id)

// 2. Send the kickoff message
await client.beta.sessions.events.send(session.id, {
  events: [{ type: 'user.message', content: [{ type: 'text', text: 'Hello' }] }],
})

// 3. Consume events
for await (const event of stream) { /* ... */ }
```

Step 1 has to come before step 2. If you send first, the agent may process the message and emit its earliest events before your consumer is attached, and you would miss them. The `for await` loop comes last and iterates over the stream that you opened in step 1.